**Counting members who have no instructions**

A dashboard tile labeled "members without instructions" can overstate its number when built on the Claude Compliance API user preferences endpoint, a beta feature for Claude Enterprise organizations only. Some people who are missing from the default list, or who show `null` for both `conversation_preferences` and `cowork_global_instructions` under `include_unset=true`, may have instructions after all. The endpoint reports certain members as having none, including after they save fresh text, and gives no marker for telling them apart from members who set nothing. Those members have withheld instructions.